A freelance web developer named Tomasz wrote several reusable commands for Claude Code, each picking out separate values typed after the command name. He found the long notation tedious and wanted to know the current way to refer to one value at a time.

Claude Code 2.1.19 made two changes to how custom commands reach individual arguments. It added a shorthand, `$0`, `$1` and so on, for accessing individual arguments. It also changed the indexed argument syntax from a dot form to a bracket form:

```
$ARGUMENTS.0     (earlier indexed syntax)
$ARGUMENTS[0]    (bracket syntax, from 2.1.19)
$0, $1           (shorthand, added in 2.1.19)
```

For Tomasz, the practical step was to look through his custom commands for the dot form `$ARGUMENTS.0` and rewrite it with brackets, or to use the shorter `$0` and `$1` notation.